Every quarter, Joaquín tidies a spreadsheet of his company's active Claude Platform workspaces by messaging each team lead to ask which ones they have retired. Replies arrive late or never.

He can get the answer from the Claude Compliance API activity feed instead. When a workspace is archived, the feed records a `platform_workspace_archived` activity, and its `workspace_id` field holds the tagged ID of the archived workspace.

```
GET /v1/compliance/activities?activity_types[]=platform_workspace_archived
```

Joaquín collects the `workspace_id` from each entry and marks the matching rows in his spreadsheet as archived. The results are paginated, and a page can contain fewer than `limit` activities while `has_more` is still `true`, so he continues requesting pages until `has_more` is `false`.